**Only the first call carries the full headers**

During code review at a home-appliance company, a teammate spots a gap in the script that exports Claude Enterprise costs. The opening request sets its headers by hand, while the loop that fetches later pages and the retry path build requests without the one that states the API version.

The Claude Enterprise Analytics API handles versioning through the `anthropic-version` header, and clients send it on every request, whichever endpoint they call. That includes follow-up pages and retries. The available values are listed on the API versions page of the Claude Platform documentation.

Setting the header once on a shared session covers all paths. In Python with the `requests` library:

```python
import os
import requests

session = requests.Session()
session.headers["anthropic-version"] = os.environ["ANTHROPIC_VERSION"]
```

All calls then go through `session`, alongside the organization's Analytics API key.